**Placements for the Claude LTI Developer Key**

Placements is a section of the Claude LTI Developer Key, the key that an administrator creates in Canvas to connect it with Claude for Education. The section comes with default entries. Anthropic recommends removing those defaults and adding two options in their place: "Course Navigation" and "Assignment Edit." The administrator clicks "Save" once the placements are set.